**Sizing storage for run and phase text**

Someone building a table to record workflow progress in Claude Managed Agents (beta) can plan around two lengths, 64 and 256 characters. Both runs (executions of agent-written workflow programs) and their phases are held to them, because the server shortens longer text. The 256-character length belongs to `description` and the 64-character length to `name`, written `Description` and `Name` in C# and Go.